A clinic administrator is asked to pull together background numbers so the supervising attorney can get through software setup without stopping to look things up. What should go on the sheet? For Anthropic's legal-clinic plugin, Part 1 of `/legal-clinic:cold-start-interview` takes about 2-3 minutes and, besides practice area, asks about the clinic and its clients.

On the clinic side, the attorney gives the clinic's name and school, the number of students this semester, roughly how many cases are active at a time, and how many professors or attorneys supervise. On the client side, the interview asks who typically walks in and what they are facing, which languages are spoken beyond English, and the common referral sources, such as legal aid, a court self-help center or community organizations. The administrator can prepare these notes, but the supervising attorney must run the interview.